**Doing the steps in the right sequence**

A container port's assistant has Claude start slow crane-scheduling runs. The developer saves each reply first and answers its calls afterwards, and one crash during a pause left a saved call with no answer.

Anthropic's Python tutorial loop for async tools on the Claude Messages API processes a response with tool calls in a fixed order:

1. Compute the hold limit, the longest time a `wait` call stays unanswered.
2. Collect late results (final outputs of background calls) with `take_finished(limit)`.
3. Answer the non-wait calls.
4. Answer the `wait` calls, once every new call has started.
5. Store the response.
6. Store first results followed by late results.

```python
add_response(response.content)
add_results([*first_results, *late_results])
```

The response enters `messages` only when each of its calls has a result, so an error during a hold can't leave a call unanswered.